The `zoom-general` skill of the partner-built Zoom plugin (`anthropics/knowledge-work-plugins`) has a rule called "Ambiguity Resolution (Ask Before Routing)". When a prompt matches both the API path and the MCP path with similar confidence, it tells Claude to ask one short clarifier before execution: "Do you want deterministic REST API automation, AI-agent MCP tooling, or a hybrid of both?" A REST answer leads to `zoom-rest-api`, an MCP answer to `zoom-mcp`, and a hybrid answer to `zoom-rest-api + zoom-mcp`.